**Q: Our codebase uses camelCase everywhere, so I labelled my Claude Agent Skill `invoiceParser`. A colleague says that won't fly. Who's right?**

Your colleague is. The `name` field in the YAML frontmatter of `SKILL.md` accepts lowercase letters, numbers and hyphens only, and the capital `P` breaks that rule. Switching to `invoice_parser` or `invoice parser` would fail as well, because underscores and spaces fall outside the allowed set. `invoice-parser` uses only permitted characters.

A `name` is invalid in any of four cases:

- It runs longer than 64 characters.
- It contains a character other than a lowercase letter, a number or a hyphen.
- It includes XML tags.
- It uses a reserved word.

The field is required, so check the new value against all four before sharing the Skill.